A genealogy assistant magnifies part of a scanned census page. The executor attached its list of open pages to that result, yet Claude's view showed no tab summary. This is expected behavior of the browser use tool (`browser_toolset_20260801`).

Normally the Claude API converts the `browser_state` block (your tab inventory) into a Tab Context footer below the result's text. It skips the footer in three situations, even though the block is there:

- The result answers a `zoom` call, as in the census case.
- The result has no `text` block, for example a `screenshot` returned as an image alone. A block reporting a download event is the exception, because the API adds the download lines as text and the footer follows them.
- `tabs` is empty and the call carried no `tab_id`, which leaves no tab to name.

Check for these cases before suspecting a bug in your executor.